The security team at a bike-sharing startup tightened network rules on one of its GitHub organizations last week. Since then, a developer's requests for a Claude Tag Bundle's repositories keep ending in `503`, however long the backoff runs.

With the Claude Tag API (beta, for Claude Enterprise organizations only), a `503` on repositories that doesn't clear is a signal to stop retrying and look at GitHub. Check every GitHub organization in the Bundle and confirm that none blocks Claude's GitHub App. An IP allowlist is one example of such a block.

A second lasting cause applies if the request adds a repository: organizations that store data outside the US get a `503` whenever they add one, which the Anthropic account team can confirm. If neither cause explains the failure, contact support.